The `id` field appears on the results of both `client.beta().environments().create(params).await?` and `client.beta().agents().create(params).await?` in the Anthropic Rust SDK. For the first call it is the environment ID, and for the second it is the agent ID. Both calls are async, which is why `.await?` comes before `.id`. These are the values that a Claude Managed Agents (beta) application stores. Below, `params` is an `EnvironmentCreateParams` value.

```rust
let environment_id = client.beta().environments().create(params).await?.id;
```